**Our app has to rewrite the system prompt mid-conversation. Is there any way around the 400 on Claude Sonnet 5.6?**

Yes, through a beta control. When a thinking block goes back to the Messages API, Claude Sonnet 5.6 runs a prefix check confirming that the system prompt, tools and earlier messages before that block are unchanged. A failed check gives the "bound to a different conversation" 400 error by default. If the edit is unavoidable, add the `thinking-binding-controls-2026-08-01` beta header and set `prefix_mismatch_behavior` to `"drop_block"`:

```json
{
  "model": "claude-sonnet-5-6",
  "max_tokens": 16000,
  "thinking": {
    "type": "adaptive",
    "block_binding": { "prefix_mismatch_behavior": "drop_block" }
  },
  "messages": [{ "role": "user", "content": "..." }]
}
```

Keep sending the header and the setting until that conversation ends.